One end user can be represented by one vault in Claude Managed Agents (beta), a vault being a container for MCP (Model Context Protocol) server credentials. Label it with the person's name and attach your own user identifier as metadata, for instance `'Alice'` and `['external_user_id' => 'usr_abc123']`. The object that comes back has a `vlt_`-prefixed ID. In PHP the method to call is `$client->beta->vaults->create`.

```php
$aliceVault = $client->beta->vaults->create(
    displayName: 'Alice',
    metadata: ['external_user_id' => 'usr_abc123'],
);
$vaultId = $aliceVault->id; // starts with vlt_
```